**With Windsor.ai for Shopping Feeds, I assume each ad platform and store needs its own separate server. Correct?**

No, they share one. The Windsor.ai for Shopping Feeds plugin for Claude puts eight data sources on a single server, and the connector that it includes, Windsor Shopping, connects to `mcp.windsor.ai`. On the advertising side, the sources are Meta Ads, Google Ads and Microsoft Ads (Bing Ads). Google Analytics 4, Google Search Console and Google Merchant Center make up the rest of the Google coverage. Shopify and WooCommerce complete the list of eight.